**I keep telling Claude to be brief and cite its sources, every single time. Can I set that once for our whole Slack channel?**

Yes. Claude Tag (Claude working in your Slack workspace) takes standing instructions when you tell it in the channel, as you would ask a teammate:

```text
@Claude remember for this channel: keep replies short, and always include a link to the source.
```

The instruction saves to channel memory, which is what Claude retains about that channel. It applies to everyone's threads in the channel, not only yours, so your teammates get the shorter, linked replies too. You can confirm by asking "what do you remember about this channel?"